**Can I pull usage and cost reports through the ant CLI or an SDK now that the Admin API is there?**

Not as of the Aug 26, 2026 announcement. When Anthropic brought the Admin API in beta to the ant CLI and the Python, TypeScript, C#, Go, Java, PHP, and Ruby SDKs, two groups of endpoints were left out. One was usage and cost reports. The other was the Claude Enterprise user-management and analytics endpoints. Anthropic said that these "remain curl-only for now," so at that date they were reached with curl and not through the CLI or `client.beta.organization`. Areas such as members, workspaces, API keys, and rate limits were included in the release.